**Is it useful after the research phase?**

Before approving a new tool for her team, an engineering manager at a travel agency asks a practical question. The team's Airwallex project will run from early reading through debugging to final checks before launch, and she does not want something that only helps in the first week.

The Claude marketplace listing for Airwallex Developer, a Model Context Protocol (MCP) server, says that it covers more than the opening stage. It describes "developer lifecycle support from knowledge search, to troubleshooting, to simulations and go-live testing." According to the listing, the server provides this by bringing Airwallex documentation, API references and sandbox testing tools directly to Claude.

She can compare those four named stages with her project plan: knowledge search, troubleshooting, simulations and go-live testing. If they fit, the team adds the server through "Add to Claude" and uses sandbox credentials to start.